Describing a document in ordinary language is enough to start one, according to the marketplace listing for this Claude plugin: a simple prompt generates an agreement, a form, or another document that can be signed. Four things are then adjusted through conversation, namely fields, recipients, signing order, and workflows. The plugin that works this way is Jotform Sign.